January 2027 is when the advisor in Claude Code starts turning off, because the feature is deprecated. When Claude puts a question to the advisor tool, a model responds, and you can choose which model that is. The key that makes this choice is `advisorModel`, which Claude Code accepts in user, project, local or organization-managed settings.